An agency account manager has a client call soon and wonders how long a 36-second talking-avatar video takes to produce. The QuickDesign skill's UGC video pipeline (anthropics/claude-plugins-community repository) puts it at about 6-8 minutes. The order of work explains the number. Segment 1 must be generated first with Seedance 2.0 reference-to-video, because later segments use its extracted audio as their voice reference. Segments 2..N are independent of one another and run in parallel. Total wall time is therefore roughly Segment 1's time, plus the longest parallel segment, plus concatenation, the step that joins the clips:

```bash
quickdesign video concat <seg1.mp4> <seg2.mp4> <segN.mp4> -o <final.mp4>
```

She should also expect a pause after Segment 1: on multi-segment plans the pipeline has a hard stop for the user's approval before audio extraction and the parallel renders begin.